Rhizome AI, a plugin in the Claude Marketplace, lists a set of FDA datasets that it covers. For drug, biologic and device approvals, its listing names Drugs@FDA, Purple Book, Orange Book, 510(k)/De Novo and PMA. The FDA coverage also includes DailyMed labels, guidance (including product-specific guidance), advisory committees, CRLs, warning and untitled letters, 483s and inspections, recalls, orphan designations, clinical trials, the CFR and the Federal Register.